**`cfu_[topic-slug]_student.html`**

`cfu_[topic-slug]_student.html` is the student file that Anthropic's `k12-check-for-understanding` skill (repository anthropics/k12-teacher-skills) has Claude produce for each math check. It is printable and can be distributed as-is. Its contents are limited to the item prompts, the answer choices, and a name/date line; a constructed-response item, where the student writes an answer, gets response space in place of choices. The file carries no meta block, no marker for the correct answer, no source label and no next-step language.